Two monitoring products are on trial at a company that makes a meeting-notes assistant. The engineer running the comparison worries that each product will show the Claude calls as anonymous steps until he renames fields to match what that product expects, and that he will do the work twice.

With OpenTelemetry tracing on Claude Platform, that renaming may be unnecessary. A span is one step in a trace, such as a model request or a tool use, and it carries attributes that describe the step. The Claude API and the Anthropic SDK take those attributes from the OpenTelemetry GenAI semantic conventions. An observability platform that supports the conventions can recognize the spans without extra setup. The condition is on the platform's side, so the engineer's first check is whether each trial product supports the GenAI semantic conventions.